**Why a reloaded chat matches the streamed one**

A reloaded page should show the same turns, and the same turn stats, that appeared while the answer was streaming. One way to get that on Claude Managed Agents is to pass both inputs, the history fetched from the session's event log and the live array of events, through identical code. The road trip planner quickstart in anthropics/claude-quickstarts takes this approach with a single fold from events to turns, located in `src/lib/transcript.ts`.